`.claude-plugin/plugin.json` is the location of the manifest in the standard plugin example of the plugin-structure skill (part of the plugin-dev plugin in anthropics/claude-plugins-official). The manifest is the JSON file that describes the plugin. In this sample Claude Code plugin, `code-quality`, it is the only file shown inside `.claude-plugin/`. The component directories sit next to that folder at the plugin root:

```
code-quality/.claude-plugin/plugin.json
code-quality/commands/
code-quality/agents/
code-quality/skills/
code-quality/hooks/
code-quality/scripts/
```